An online tutoring company gives its grading agent a folder of answer keys. The master keys are safe, but the developer also needs the copy the agent reads during a session to stay exactly as delivered, so every essay is scored against the same key.

With Claude Managed Agents (beta) in a self-hosted sandbox, the keys sit in a memory store, a set of memories that the worker process downloads as files. Attaching it with `access: "read_only"` makes the `write` and `edit` tools refuse changes, but other routes to the disk remain open. To keep the local copy unchanged too, take two steps:

1. Disable the `bash` tool for that agent.
2. Give the agent no custom tools or MCP servers that write to the sandbox's filesystem.

Changes through those routes never reach the store, but they aren't blocked locally.